The Black Diamond plugin for Claude names two groups as its intended users: advisors and operations teams. Its Claude marketplace listing gives three situations it was built for, which are prepping for client meetings, researching billing questions, and scanning the book for opportunities. The plugin connects Claude to client, portfolio, and performance data in Black Diamond.